**Listing finish dates for a quarterly newsletter**

For the staff newsletter at a design agency, Ingrid wants to congratulate people who finished a Claude Academy course this quarter, so she needs finish dates. The Claude API's List Academy Enrollments endpoint, `GET /v1/organizations/academy/enrollments`, returns one record per member and course. When an enrollment has the `completed` status, the status object includes `completed_at`, an RFC 3339 timestamp of when the member completed the course.

```json
"status": {
  "type": "completed",
  "completed_at": "2026-12-08T18:04:10Z"
}
```

The value is null when the date is not known. A null there does not mean the course is unfinished, so Ingrid decides completion from `type` and sets undated finishers aside for a separate look.

She needs an Admin API key with the `read:academy` scope. Only Claude Enterprise organizations have the endpoint, which is unavailable to Claude Platform (Claude Console) organizations and those with HIPAA readiness enabled.